Most of the time, Luca Bianchi's chat tool reads replies from a Model Context Protocol (MCP) server without trouble. On some longer tool calls, though, its JSON parser crashes because the reply arrives as a series of events rather than one object. He suspects a server bug.

The server is behaving correctly under MCP's Streamable HTTP transport. When it receives a JSON-RPC request, it MUST return one of two content types:

```
Content-Type: application/json
Content-Type: text/event-stream
```

The first carries a single JSON object. The second is a Server-Sent Events (SSE) stream scoped to that request, carrying request-related notifications followed by the final response. The client MUST support both, so the fix belongs in Luca's code: read the `Content-Type` header and parse either a JSON object or an SSE stream accordingly.